While extending a key restriction for a comic book subscription service, an engineer copies an existing statement and swaps in `bedrock-runtime:` as the prefix, guessing that IAM names mirror endpoint names. The goal is to stop long-lived keys from reaching Claude through the `InvokeModel` and `Converse` APIs.

The guess is wrong. For Amazon Bedrock's `bedrock-runtime` endpoint, the action and the condition key begin with plain `bedrock:`. To block long-term bearer tokens (Amazon Bedrock API keys) there, the Deny statement:

* denies the action `bedrock:CallWithBearerToken`
* sets `Resource` to `*`
* uses `StringEquals` to require that `bedrock:bearerTokenType` equals `LONG_TERM`

The same token also works on the `bedrock-mantle` endpoint, so the policy keeps a separate Deny statement with `bedrock-mantle:CallWithBearerToken` and `bedrock-mantle:bearerTokenType`. The policy stops long-term tokens from being used but not from being generated.